**Q: What concrete workflow changes did people make after a Claude error got past them? I'd like ideas I can copy.**

Anthropic's Education Report "How people check Claude's work," drawn from interviews with 129 Claude Academy participants, lists some of the practices adopted by people who had missed an error from Claude:

- **Quotes first:** require Claude to quote its source text before it offers a recommendation or analysis.
- **Approval gates:** approve each step of a multi-step task instead of reviewing only at the end.
- **Multiple agents:** use several AI agents at once, with one producing the work and others checking different parts of it.

All three restructure the workflow itself. These participants changed their process rather than checking harder or becoming experts in a new field overnight.